**Worked example: an eval for an AI that reviews clinical trial documents**

The Claude Academy course AI Fluency for Scientists (beta) introduces evals with a real one. An eval, in the course's sense, is a reusable check on whether an output is good: a list of the attributes that a good output has, each paired with a statement of what passing looks like.

The AI under test reads clinical trial documents and flags possible errors. Every error it flagged was graded against seven criteria, and the course shows three of them.

| Criterion | Condition for a pass |
|---|---|
| Is the error real? | The document's own text proves it. |
| Does it affect the results? | A correction would change the trial's rule for declaring success, its stated statistical power, or the width of its confidence intervals. |
| Is it a mistake, not a choice? | It looks like an oversight. |

Suppose the AI flags that two parts of a document give different sample sizes. The first criterion passes, since the text itself shows the conflict. The second passes only if fixing the number would alter the success rule, the stated power or the interval width. The third fails if the document explains the choice, or if a careful author could reasonably have made it on purpose.

Learners then use the same two-column shape for a Claude skill they have built. They start small, with three attributes of a good output and one pass line under each. The first version is theirs to write, because they are the ones who know what good work in their field looks like. Claude comes in afterward to make the draft sharper.